**I want to diff what my agent's memory said before and after an edit. Where do I get the complete old text?**

Retrieve the old version by its ID. In a Claude Managed Agents memory store (beta), every edit creates a memory version, and fetching one individually returns the same fields as the list response, such as `id` and `operation`, plus the full `content` body. In Python, with `version_id` taken from the version list and `store` as the memory store:

```python
version = client.beta.memory_stores.memory_versions.retrieve(
    version_id,
    memory_store_id=store.id,
)
print(version.content)
```

The C# and Go SDKs name the field `Content`. Fetch both versions this way and compare them. Past versions might be deleted after 30 days, so export any you need for longer through the API.